# Design note: two role types for Workspace membership in the Claude API

An integration with the Claude API's beta Create Workspace Member endpoint meets the field name `workspace_role` twice, once in the request body and once in the response. The two fields have different types, so a client should model them separately.

| Role value | Request (`BetaNoBillingWorkspaceRole`) | Response (`BetaWorkspaceRole`) |
|---|---|---|
| `"workspace_admin"` | yes | yes |
| `"workspace_billing"` | no | yes |
| `"workspace_developer"` | yes | yes |
| `"workspace_restricted_developer"` | yes | yes |
| `"workspace_user"` | yes | yes |

**Outgoing side.** A role picker or input validator for new members should offer four values. The billing role stays out because `workspace_role` in the request cannot be `workspace_billing`.

**Incoming side.** The endpoint returns a `BetaWorkspaceMember` object, whose role type lists all five values, `workspace_billing` included. A parser that reuses the four-value request enum would be narrower than the response type, so it should accept the fifth value too.

**The rest of the object.** Besides `workspace_role`, a `BetaWorkspaceMember` has `type`, `user_id` and `workspace_id`. The `type` value is fixed at `"workspace_member"` and can be modeled as a constant. An HTTP 200 body like the following makes a suitable test fixture:

```json
{
  "type": "workspace_member",
  "user_id": "user_01WxYzAbCdEfGhJkMnPqRsTu",
  "workspace_id": "wrkspc_01AbCdEfGhJkLmNpQrStUvWx",
  "workspace_role": "workspace_admin"
}
```

The fixture's IDs carry the prefixes `user_` and `wrkspc_`, for the user and the Workspace respectively.